A freelance developer has been asked by a client to keep AI coding costs down. She wants to see how much of her usage is cheap re-reading of stored context, and which habits keep that share high.

In Claude Code, this command shows how much of her usage is cached reads:

```
/usage
```

Anthropic, in its article on Claude Opus 5.5 and context-heavy sessions, recommends three ways to protect that number. Pick the model at the start of a session rather than switching midway. Compact before stepping away rather than after. And for anyone on an API key or cloud provider, set the one-hour cache lifetime for long sessions. The number matters because Anthropic says cache reads make up the majority of agentic and coding work costs, and Opus 5.5 cut the price of reading a cached token by 60% for token-billed usage.